**Question:** Hi! My user asked something, the API paused to compact, and I still owe them an answer. Where does the reply come from, especially if no summary got written?

**Answer:** It comes from a second call. In the keep-recent-turns pattern for threshold compaction (beta, Messages API), any response to a `pause_after_compaction` request that holds a `compaction` block is followed by another request. In Python, where `compaction_block` is the block found in the first response:

```python
if compaction_block is not None:
    response = client.beta.messages.create(
        betas=["compact-2026-01-12"],
        model="claude-opus-5-6",
        max_tokens=16000,
        messages=messages,
        context_management={"edits": [{"type": "compact_20260112"}]},
    )
```

What differs is `messages`. If the block contains a summary, send the rebuilt history: the block plus the turns you kept. If its `content` is `None`, send the full history unchanged. Both cases keep the beta header and the edit.